`drop_block` is a `prefix_mismatch_behavior` mode on the Claude API that drops `thinking` blocks failing the preserved-thinking prefix check. For a harness that keeps client-side truncation without the `compact-2026-09-04` beta, sending it from the compaction onward has the same effect as removing the retained turns' thinking through a deterministic, recorded strip. A strip must never happen in the middle of a tool round. With either option, measure the effect and record the decision.